**Troubleshooting: a Managed Agents design does not match the target platform**

**Situation.** A team prototyped on the Claude API with Managed Agents, using an SDK session tool runner to execute its own tools. The team now plans to deploy on another cloud and cannot find Managed Agents in that platform's tool runner support. The tool runner is the SDK helper that runs a developer's tools when Claude calls them.

**Check the AWS product name.** Claude Platform on AWS and Amazon Bedrock have different support. Claude Platform on AWS matches the Claude API, with beta tool runner support for both the Messages API and Managed Agents. For Amazon Bedrock and Amazon Bedrock (bedrock-runtime), the listed support is the Messages API, in beta for all models, with no Managed Agents entry.

**Check Google Cloud and Microsoft.** Claude Models on Google Cloud, whether Anthropic managed or Google managed, has beta Messages API support for all models and no Managed Agents listing. Microsoft Foundry is the same.

**Check the SDK.** The session tool runner, which executes the developer's tools for a session's custom tool calls, exists in the Python, TypeScript and Go SDKs.

**Resolution.** One path is to keep the Managed Agents design and deploy on the Claude API or Claude Platform on AWS. The other is to rebuild on the Messages API tool runner, which all of these platforms support in beta. That second path changes who drives the loop. In Managed Agents the session runs the agent loop and the session tool runner supplies tool execution, whereas the Messages API tool runner handles the agentic loop in the SDK.